Safety Case review under Enterprise Frontier Safeguards (EFS) on Amazon Bedrock goes to the party that holds the S3 bucket and KMS key. The platform, a company serving Claude to its end customers, decides the holder for each eligible end customer. A platform that holds the bucket and key stores the data in its own bucket and does the reviewing. An end customer that holds them has the data in its bucket and reviews the Safety Cases itself.